`AcademyEnrollment` is an object in the Claude API's organization Academy endpoints. The API reference defines it as "One member's record in one Claude Academy course." Its scope is therefore narrow: it concerns a single member of the organization and a single course, not the member's activity across several courses or a whole group's activity in one course.